Tomás has just installed a legal review tool at the hardware company where he is product counsel. Years of launch decisions sit in the company's ticket system, and he wonders how to get that history into the tool before asking it anything.

In the Product Counsel Plugin from Anthropic's claude-for-legal repository, the first step is the cold-start interview:

```
/product-legal:cold-start-interview
```

The interview connects to the launch tracker (Jira/Linear) and reads ten past launch reviews. From them it learns what the company actually blocks and what it waves through. It then builds a risk calibration table, which captures those company-specific judgments.

Tomás should run it before anything else because every other skill in the plugin reads from that table. Launch reviews, marketing claims reviews and quick triage answers all draw on what the interview recorded.